`requireScopes(requiredScopes)` is an example Express.js middleware factory in the Authorization Patterns reference of the Zoom plugin for Claude. It takes an array of scopes required for a route and returns an async middleware. That middleware strips the `Bearer ` prefix from the authorization header to get the token, looks up token info with the reference's `getTokenInfo` helper, splits the space-separated `scope` string, and filters the required scopes to find missing ones.

```javascript
const token = req.headers.authorization?.replace('Bearer ', '');
const tokenInfo = await getTokenInfo(token);
const tokenScopes = tokenInfo.scope.split(' ');
const missingScopes = requiredScopes.filter(
  scope => !tokenScopes.includes(scope)
);
```